Shoppers comparing used cars in an iPad app want current listings looked up and loan payments calculated. The developer would rather not build a search client and a calculation sandbox into the app.

Server tools cover both jobs. Claude for Foundation Models, the beta Swift package that adds Claude to Apple's Foundation Models framework on the OS 27 betas, offers three: `.webSearch`, `.webFetch` and `.codeExecution`. They run on Anthropic's infrastructure within a single round trip, leaving the framework nothing to call on the device. List them in the `serverTools:` array of `ClaudeLanguageModel`, here with Claude Sonnet 5 and the app's credential as `auth`:

```swift
let model = ClaudeLanguageModel(
  name: .sonnet5,
  auth: auth,
  serverTools: [.webSearch(maxUses: 5), .codeExecution]
)
```

Both `.webSearch` and `.webFetch` accept an optional `maxUses` and an optional `domains` filter, written as `.allowing([...])` or `.blocking([...])`.